**Getting a bearer token without an SDK on Claude Models on Google Cloud (Anthropic managed)**

Calling Claude Models on Google Cloud (Anthropic managed) with plain HTTP, such as from cURL, means supplying the credential yourself. The service expects a Google access token issued from Application Default Credentials, not an API key. Such tokens last only a short time, so a script should generate a fresh one at the moment of use instead of saving one. Where the gcloud CLI is installed, the following command produces it:

```bash
gcloud auth application-default print-access-token
```